The Claude connectors directory, launched on July 14, 2025 as a listing of tools that connect to Claude, was presented by Anthropic as an answer to repeated explanation. Under the heading "Context changes everything," Anthropic argued that most AI interactions begin with the user explaining everything, including project details, deadlines, and tools, over and over again. In Anthropic's words, "It's like starting from scratch every time."